**Making Claude wait on all MCP tool calls**

To have Claude hold until each Model Context Protocol (MCP) tool call finishes, including calls the server turns into long-running MCP tasks, use one environment variable in an interactive Claude Code terminal session. This `settings.json` content does it:

```json
{"env": {"CLAUDE_CODE_MCP_AUTO_BACKGROUND_MS": "0"}}
```

The value `0` for `CLAUDE_CODE_MCP_AUTO_BACKGROUND_MS` affects every MCP call, not just tasks. Pressing `Esc` or hitting a tool call time limit during the wait ends the call.